**How to Run a First Apply with the Anthropic Terraform Provider (Beta)**

These steps assume a `main.tf` whose provider block reads the organization ID from a variable:

```hcl
variable "organization_id" {
  type = string
}

provider "anthropic" {
  organization_id = var.organization_id
}
```

1. Confirm the prerequisites. You need Terraform at version 1.11 or newer and the `ant` CLI. If the configuration contains Managed Agents resources, your organization also needs access to Claude Managed Agents.

2. Clear competing credentials. When your shell exports `ANTHROPIC_API_KEY` or `ANTHROPIC_AUTH_TOKEN`, that value wins over a terminal login, so remove the variable with `unset`.

3. Sign in with `ant auth login`. The command stores your login in a profile, which is a named configuration file, and the provider picks that profile up.

4. Look up your organization ID. It is shown on the Organization settings page of the Claude Console, and `ant auth status` prints it as well.

5. Export the ID as `TF_VAR_organization_id`, then initialize, plan and apply. Replace the zeros with your own ID:

```bash
ant auth login
export TF_VAR_organization_id="00000000-0000-0000-0000-000000000000"

terraform init
terraform plan
terraform apply
```

6. Run `terraform plan` one more time. The expected result right after an apply is `No changes`. Should the plan list changes that you never made, treat them as a provider bug and open an issue in the `anthropics/terraform-provider-anthropic` repository on GitHub.